**Size limit of the `Anthropic-Allowed-Tenant-Ids` header**

`Anthropic-Allowed-Tenant-Ids` is the header through which an agency's network proxy tells Claude for Government which tenants may be reached from that network. Its value is a comma-separated list of tenant IDs, and the list can hold at most 64 of them. A request whose header lists more than 64 tenant IDs is rejected with HTTP 400 and the error code `tenant_restriction_header_invalid`.